Durable asynchronous execution in the Model Context Protocol (MCP) is provided by an extension, and the aim is for it to become part of the core protocol. Implementation feedback is the basis for fully stabilizing it. The extension is Tasks (`io.modelcontextprotocol/tasks`), and the MCP Tasks and Events Working Group lists its full stabilization and its promotion into core MCP among the criteria by which the group's success is measured.